**Usage-tier spend caps, thinking types and speed in Ruby**

A Console organization's usage-tier spend cap began showing up as a read-only spend limit in the Anthropic Ruby SDK on 2026-10-15. On that date the thinking types in model capabilities also came to include `between_tools`, and Messages gained a way to set and read speed, through the `speed` parameter and `usage.speed`. All three changes belong to one release, version 1.80.0.